Ines administers Claude Code for a platform team whose usage dashboards are fed by OpenTelemetry events and metrics. Her developers wanted Claude to make tool calls from scripts, and she did not want to give up the dashboards for it.

The feature they want is Code Mode. Claude Code 2.1.329 (November 19, 2026) added support for turning on Code Mode while OpenTelemetry events and metrics are enabled, and each tool call that the code makes sends its events. One limit stayed: tracing still keeps Code Mode off, so machines with tracing enabled won't get it.

The same release changed Code Mode to also start when telemetry, nonessential traffic or feature flags are turned off. Turning those off therefore no longer prevents it. For any machines where Ines doesn't want Code Mode, she can keep it off as an administrator in managed settings.